**Q: Two teammates got different "enterprise policy" errors from `claude mcp add`. Same cause?**

No, Claude Code uses a different message for each list, so the wording tells you which one stopped the MCP server.

When the server is on a denylist (`deniedMcpServers`), the command fails with:

```
Cannot add MCP server "<name>": server is explicitly blocked by enterprise policy
```

When the server simply isn't on the allowlist (`allowedMcpServers`), the failure reads:

```
Cannot add MCP server "<name>": not allowed by enterprise policy
```

"Explicitly blocked" means an entry denies that server, while "not allowed" means no allowlist entry permits it. A denied server stays blocked even if it is also allowlisted.